**`jsonb` key order in the Postgres `SessionStore`**

`jsonb`, the Postgres type in which the TypeScript Claude Agent SDK's reference Postgres `SessionStore` adapter keeps transcript entries, reorders object keys. An entry can therefore come back with its keys in a different sequence from the one written. This is safe under the `SessionStore` contract, because the SDK never byte-compares entries. Your own code should avoid byte-for-byte comparison of entries too.